**`systemctl disable --now` for existing runners**

`sudo systemctl disable --now <runner-unit>` stops an existing Claude Code self-hosted runner on its VM before you apply the egress rule for the self-hosted Agent Proxy (public beta). Run it on each runner's VM with your unit's name:

```bash
sudo systemctl disable --now <runner-unit>
```

In Kubernetes, scale a Deployment of runners to 0 replicas instead, because Kubernetes replaces its deleted pods. Also stop runners that your `spawn-runner` hook started, such as Jobs. Stopping runners interrupts their sessions.